**What are the main parts of the Model Context Protocol spec? I'm new and want a map before I start reading.**

Version 2026-07-28 of the Model Context Protocol (MCP) specification has seven components:

- **Base Protocol**: the core JSON-RPC message types.
- **Versioning and Compatibility**: negotiating the protocol version and extensions, and interoperating with earlier revisions.
- **Message Patterns**: request and response, multi round-trip requests (MRTR), and subscribe and notify.
- **Authorization**: the authentication and authorization framework for HTTP-based transports.
- **Server Features**: the resources, prompts and tools that servers expose.
- **Client Features**: elicitation, which clients provide. Sampling and root directory lists are deprecated.
- **Utilities**: cross-cutting concerns such as argument completion and pagination. Logging is deprecated.

These layers keep concerns separate while still allowing rich interaction between clients and servers.